API version `2026-10-21` is the dividing line for how Claude Sonnet 5.6 treats sampling parameters. Versions before it return a 400 error only when `temperature`, `top_p` or `top_k` has a non-default value, or when `temperature` and `top_p` are sent together. Otherwise, the mere presence of any of the three in the request body triggers the 400 error, even at its default value. Code migrating from Claude Sonnet 4.6, Sonnet 4.5, Sonnet 4 or Haiku 4.5 should remove all three and guide the model through the prompt.